**Q: If Claude Code can't read one of the folders where it keeps transcripts, do I lose the history when I reopen a stopped background session?**

Claude Code v2.1.214 handled this case. Starting with that release, reopening a stopped background session restored its saved conversation even when a folder in the transcript store, where Claude Code saves session transcripts, couldn't be read.

A background session is a full Claude Code conversation that keeps running without a terminal attached. You manage these sessions in agent view, a research-preview feature opened with `claude agents`, and you attach to a session's row to enter its full conversation. If an unreadable folder blocks a restore for you, check whether your version predates v2.1.214.